**Noticing that a conversation was reset**

Amara maintains a Python customer-support agent and guesses that a conversation was wiped whenever the cost number goes down. She would prefer a direct signal.

The Claude Agent SDK provides one. In streaming input mode, where a single `query()` call carries multiple user turns, the running cost totals start over when the app sends `/clear`, `/reset`, or `/new`. At each reset the SDK emits a message into the stream: `ConversationResetMessage` in Python and `SDKConversationResetMessage` in TypeScript. Watching for that message lets the app detect resets from the stream itself.

Amara checks her installed version first. Before Python SDK v0.2.137, the Python iterator dropped the reset message, so it never reaches the app. On those versions she must count the resets herself from the `/clear` turns that her app sends.